To move quickly through a JavaScript refactor, Andre put Claude Code in the mode that accepts file edits without asking each time. Source files change smoothly, but when the work reaches `.npmrc` a permission prompt appears. He suspects that the mode has switched itself off.

The mode, `acceptEdits`, is still on. Claude Code 2.1.160 (June 2, 2026) made `acceptEdits` prompt before writing build-tool config files that grant code execution. The release named these examples, and the list is not exhaustive:

- `.npmrc`
- `.yarnrc*`
- `bunfig.toml`
- `.bazelrc`
- `.pre-commit-config.yaml`
- `.devcontainer/`

Andre reviews the proposed `.npmrc` change, answers the prompt, and carries on. He can expect the same stop in `acceptEdits` mode whenever a task writes one of these files.